On `--resume`, Claude Code 2.1.163 made stdio MCP servers see the same session identifier as hooks and Bash; the variable that carries it is `CLAUDE_CODE_SESSION_ID`. Skill authors got a separate fix in that release for the case where a command body needs an actual dollar sign directly ahead of a digit. Placing a backslash before the dollar sign produces the literal character, an escape written as `\$`.